**Do I get anything for Agent SDK use with my Claude subscription?**

*I pay for a Claude plan and have started tinkering with the Claude Agent SDK. Is any of that included, or do I need separate billing?*

Starting June 15, 2026, eligible users on the Pro, Max, Team, and Enterprise plans can claim a monthly Agent SDK credit. It sits apart from your regular plan limits, it can be spent only on Claude Agent SDK usage, and it refreshes along with your billing cycle. Members on Standard seats of seat-based Enterprise plans aren't eligible. The credit belongs to subscriptions only, so a Claude Platform account that works through an API key doesn't receive one and stays on pay-as-you-go billing.